A potter opening her first online store finds that making mugs is the easy part; she has no one to handle ads, read sales numbers, track stock or answer customers. Anthropic's retail guide describes this as one of two challenges Shopify faced. Running an online business requires expertise in marketing, analytics, inventory management and customer engagement, and small merchants and first-time entrepreneurs often lack the resources for dedicated specialists. According to the guide, that gap creates barriers to a first sale and to ongoing growth. The second challenge sat inside Shopify: its internal teams needed faster ways to build tools without bottlenecking on engineering resources. Shopify deployed Claude for both, through an AI assistant for merchants and through internal tool building by employees.